**Why is a customer-managed key incompatible with Legacy ZDR on Claude Platform? Encrypting with our own key and storing nothing both seem like things you could switch on at once.**

They work against each other. A customer-managed encryption key (CMEK) encrypts data that is stored. Under legacy zero data retention (Legacy ZDR) on Claude Platform, Anthropic doesn't store your prompts or responses, which leaves the key without that data to encrypt. For this reason, CMEK and Legacy ZDR can't share a workspace.

The limit applies per workspace. A key can be attached to a workspace on Standard data retention (30 days), or to one that uses Enterprise Frontier Safeguards (EFS, in beta). Claude Enterprise follows a different rule: an organization there can use CMEK together with Claude Code ZDR.